**Last week I ran a few dozen throwaway test sessions with Claude Managed Agents. Have those transcripts been cleared by now?**

They are still there unless you deleted them. Sessions in Claude Managed Agents (currently in beta) are stateful resources, so each session's transcript persists until you delete it. Treat cleanup of test sessions as a step you perform yourself.

That statefulness goes together with the product's retention status. Zero data retention (ZDR) does not apply to Managed Agents, which is not eligible for it. There is a single exception: self-hosted Managed Agents under Legacy ZDR. An agent running in a `cloud` environment, on Anthropic-managed infrastructure, falls outside that exception.